**Q: Which Claude API endpoint makes a new MCP tunnel?**

Send a `POST` request to `/v1/tunnels`. The full URL is `https://api.anthropic.com/v1/tunnels`, and the operation is called Create Tunnel. It creates an MCP (Model Context Protocol) tunnel, which receives an Anthropic-assigned hostname, and MCP server URLs on subdomains of that hostname are routed through the tunnel.

Create Tunnel belongs to the Tunnels API, which is in research preview, so the request has to include this header:

```
anthropic-beta: mcp-tunnels-2026-06-22
```

As part of a research preview, the endpoint may change without a deprecation period. A newly created tunnel also rejects MCP traffic until at least one CA certificate is added.